Google and GitHub Actions are examples of issuers that other organizations share. If self-hosted Claude Managed Agents uses one and is upgraded from 0.17.0 or earlier, limit who gets a role. Without that, the server might not start, or strangers might be able to sign in. A deny rule on `sub` in a service that verifies agent tokens is the second gap: it lets tokens through until the service's rules are updated for the new claims.